Cache diagnostics, the Claude API feature that compares consecutive requests to explain prompt cache misses, has "qualified" eligibility for zero data retention (ZDR). Restrictions apply to Covered Models. Your prompts and Claude's outputs are not stored. What is briefly retained is a fingerprint consisting of cryptographic hashes and token-count estimates, which allows comparison against the next request.